Priya has just joined a small software team and must connect the company's staff directory to Zoom. Before writing any code she wants a single list of the calls Zoom offers for managing people, and she needs to know which web address those calls start from.

The Zoom plugin, kept in the partner-built folder of Anthropic's knowledge-work-plugins GitHub repository, has that list. Its file `skills/rest-api/references/users.md` is an endpoint inventory for the Zoom Users API. It mirrors the official Zoom API Hub OpenAPI document at https://developers.zoom.us/api-hub/users/methods/endpoints.json, so Priya can compare it with Zoom's own machine-readable description. The file gives the base URL as `https://api.zoom.us/v2`, and every path in its tables is added to that base. Listing users, for example, looks like this:

```
GET https://api.zoom.us/v2/users
```